`read`, `write`, `edit` and `bash` are the built-in tools that handle files and commands in Claude Managed Agents (beta). `read` reads a file from the sandbox filesystem, and `write` writes a file to it. `edit` changes a file by string replacement. `bash` runs bash commands in a shell session. All four belong to `agent_toolset_20260401` and are on by default when an agent configuration includes that toolset.